**What a handle fixes on an MCP server**

A handle is a per-record ID that an MCP (Model Context Protocol) server returns to Claude and receives back in later tool calls. It removes the guessing that a server otherwise has to do about which record a person means. Two common guesses fail: picking the most recent record can change the wrong one, and looking up by name can break because two records can have the same name. Each record gets its own handle, and that handle never changes. Claude knows from the chat which record the person means and sends the matching handle.